**Claude Code and the Claude app: two kinds of MCP time limit**

Claude Code and the Claude app restrict MCP tool calls by measuring different things. Claude Code measures the time between progress updates, the short messages a tool sends to say how far along it is, so every update gives the tool more time. The Claude app measures the whole call from start to finish. For a remote MCP server on the web and desktop, that total is four minutes, and progress updates aren't enough to keep a long call running there.